Ingrid, a technical writer, spent an afternoon restructuring a manual with Claude Code and left the conversation running without a terminal. The session has since stopped, and one folder among the saved conversation records on her machine can't be read. She wants the earlier discussion back when she returns to it.

Reopening the stopped background session is the right move on Claude Code v2.1.214 or later. That release began restoring a stopped session's saved conversation even when a folder in the transcript store is unreadable. Ingrid runs the command below to open agent view, the research-preview screen that lists her background sessions, and attaches to the session's row to enter the full conversation.

```bash
claude agents
```